`allowed_hosts` has two blind spots where Go is concerned in a Claude Managed Agents (beta) cloud environment with `limited` networking. Adding `proxy.golang.org`, `goproxy.io`, `go.dev` or similar Go module services and sites to it does not lift their restriction to some `GET` and `HEAD` requests. It also has no effect on the list of well-known public module hosts, which includes `github.com`, `golang.org` and `k8s.io`. For most modules on those hosts, `proxy.golang.org` and `sum.golang.org` provide full service, and Anthropic maintains which hosts qualify.